**Q: I heard `Write` and `Glob` permission rules don't work in Claude Code anymore. Should I delete the plain `Write` entry from my settings?**

Leave it alone. The problem you heard about concerns rules that carry a path, such as `Write(docs/**)` or `Glob(path)`. Claude Code checks file permissions against `Edit` and `Read` rules only, so it never consults those path rules and warns that they're "not matched by file permission checks".

A bare tool-name rule, meaning just `Write` or `Glob` with no parentheses and no path, works differently. Claude Code matches it at the tool level and doesn't warn about it. Only the path versions need rewriting: `Write(path)` becomes `Edit(path)`, and `Glob(path)` becomes `Read(path)` except in `--allowedTools`, where a `Glob` rule is accepted without warning.